A marketing technologist pastes long, loosely worded requests to Claude on Vertex AI, with instructions and product data jumbled together, and he isn't satisfied with what comes back. He needs to learn how to write the request itself. In the Claude Academy course "Claude with Google Cloud's Vertex AI", that is the subject of the Prompt engineering techniques module, the third in the course. An introductory lesson titled Prompt engineering comes first. Four technique lessons follow: Being clear and direct, Being specific, Structure with XML tags, and Providing examples. Given his tangled input, the lesson on structuring with XML tags is a natural one to study closely. The module finishes with a quiz on prompt engineering techniques.